**Why a variable name can fail a plugin eval run**

A Claude Code plugin eval case can hand its child session additional environment variables, but only under names that begin with `EVAL_` and continue with uppercase letters, digits, or underscores. A name such as `BUILD_MODE` doesn't fit the required pattern `EVAL_[A-Z0-9_]*`, so the run fails, while `EVAL_BUILD_MODE` is accepted. These variables are declared in the case's `env` field, which is empty (`{}`) by default. Running them through `claude plugin eval` takes Claude Code v2.1.269 or later.